**Q: Do any skills in Claude for Financial Advisors open the `providers/` folders themselves? I'm curious about the after-meeting and first-run ones.**

Both of those do, for different reasons. The `providers/` directory in Anthropic's plugin holds instructions particular to one provider's system. The post-meeting skill reads a research provider's folder before its one search for the piece that a meeting's action item names. Onboarding, the guided first-run setup, reads the folder of each system the advisor has just connected. It is looking for an example to show a new advisor that needs no client data, and `providers/cais/new-advisor-example.md` is one such file.